**`.env` entries for MCP tunnel images that you built**

`PROXY_IMAGE` takes a `tunnel-gateway` image, and `TUNNEL_CLIENT_IMAGE` takes a `tunnel-client` image, when you have built either one so that a Claude Enterprise MCP tunnel can work with a forward proxy. On a Docker Compose install, set the matching variable in `.env` for each image that you built. The value combines a repository and a digest. Every host also has to be signed in to your registry.

```bash
PROXY_IMAGE=<repository>@<digest>
TUNNEL_CLIENT_IMAGE=<repository>@<digest>
```